**My auth library refuses the ID token from Sign in with Claude. Where do I start?**

*The user gets through the Claude sign-in, then my library throws the ID token out. I've been staring at my config for an hour. What should I check?*

Compare two values. The first is `alg` in the ID token's header, which names the algorithm that signed the token. The second is the algorithm that your library or service expects. Sign in with Claude, which is in beta, signs with ES256 or RS256, and uses ES256 until the app is switched in the Claude Console. If the header says ES256 while your library expects RS256, you have an algorithm mismatch. The fixes are to set the library to ES256 or, when it can't verify ES256, to switch the app to RS256.